An API request failed for one of the helpers researching charting libraries for Priyanka, a data journalist. The helper is now sitting out a retry delay, and she would rather not watch the clock with a deadline approaching.

Priyanka is running a Claude Code agent team, an experimental feature switched on with `CLAUDE_CODE_EXPERIMENTAL_AGENT_TEAMS=1`. A lead session coordinates the work, and teammates are separate Claude Code instances that can message each other. Hers run in in-process mode, the default, where teammates are listed in the agent panel below the prompt input.

An in-process teammate that is waiting to retry a failed API request wakes up when it receives a message from the lead or from another teammate. It then retries immediately instead of waiting for the full delay. Priyanka can therefore ask the lead to send the waiting teammate a message.